An architecture firm has just approved an interior-design assistant to charge a second Claude account of theirs. The developer's database still holds the old identifiers, and the firm assumes that its spending limit followed along.

After such a move in Linked billing (Claude Platform OAuth, beta, subject to change), update your records. Store the new `connection_id`, which identifies the tie between the new Claude organization and the customer's user profile, in place of the earlier one. If you use the customer's OAuth tokens, store the new ones as well. The profile then shows as **Linked** again, through the other organization.

The limit didn't follow: the spend cap that the first organization had for your app doesn't carry over to the second. The developer should tell the firm so.